**Code-reading briefing: how the Zoom plugin's sample Team Chat bot routes a message**

In the architecture given for the AI-powered Team Chat bot in the Zoom plugin (Anthropic's `knowledge-work-plugins` repository), a user's message reaches the bot as a webhook, the bot calls a language model (Claude or GPT), and the response is parsed for intent, the action that the user wants. The outcome is a meeting created through the REST API, user info fetched through the REST API, or a response sent in Team Chat.

The sample handler for the `bot_notification` event shows the routing:

```javascript
case 'bot_notification': {
  const { toJid, cmd, accountId } = payload;
  
  // Call LLM
  const llmResponse = await callClaude(cmd);
  
  // Check for intents
  const intent = parseIntent(llmResponse);
  
  if (intent.type === 'create_meeting') {
    await handleCreateMeeting(toJid, accountId, intent);
  } else {
    await sendTextMessage(toJid, accountId, llmResponse);
  }
}
```

It has two branches, meeting creation and a plain text reply. The branch depends on `parseIntent`, which looks at whether the trimmed reply starts with `{` and, if so, returns the result of `JSON.parse`, guarded by a try/catch. Non-JSON replies and parse failures yield `{ type: 'text_response', message: llmResponse }`.

The JSON is requested by the system prompt in `callClaude`, which tells Claude to be a Zoom assistant bot, to answer ordinary requests with helpful text, and to answer meeting requests in this shape:

```json
{
  "intent": "create_meeting",
  "details": {
    "topic": "Meeting topic",
    "start_time": "ISO 8601 format",
    "duration": 60
  }
}
```

The key names differ between the two pieces: the prompt asks for `"intent"`, while the handler tests `intent.type`, and `parseIntent` returns the parsed object unchanged. An implementation has to make these names agree for the meeting branch to run.